**Comparison: who resolves a blocked join in the Zoom Meeting SDK for Web**

Many join failures are fixed outside the app's code. The error-code reference in the Zoom plugin, a Claude plugin for Zoom integrations in Anthropic's knowledge-work-plugins repository, gives a solution for each code, and the table groups those solutions by where the fix lies.

| Where the fix lies | Code | Meaning and solution |
|---|---|---|
| Host | `3625` HOST_INACTIVE | The host is inactive and must be contacted to activate the account. |
| Host | `3702`, `3709` HOST_NOT_FOUND | The host does not exist, so verify the host account. |
| Host | `3711` CANT_HOST_CONCURRENT | Multiple meetings cannot be hosted, so end the other one first. |
| Host | `4005` MEETING_CAPACITY_REACHED | The meeting is full until the host increases capacity. |
| Host | `4006` MEETING_LOCKED | The host must unlock the meeting to allow joins. |
| Admin | `3603` NOT_SUPPORT_WEBCLIENT | Web join is not allowed until an admin enables the web client. |
| Admin | `3620` EMAIL_BLOCKED | An admin blocked the email, so contact the account administrator. |
| Admin | `4007` REJECT_BARRIERS | An information barriers rejection is raised with the admin. |
| Participant | `3608` TSP_NOT_SUPPORT | TSP audio is unsupported on web, so use computer audio or phone. |
| Participant | `3611` USE_DESKTOP_OR_MOBILE | Browser join is disabled, so use the Zoom desktop or mobile app. |
| App publisher | `4011` NOT_ALLOW_CROSS_JOIN | A cross-account join was blocked, so publish the app on Marketplace (see 6.1 ToS). |

Two related codes fit none of these groups. `3621` NO_RESPONSE_FROM_WEB is a server timeout, and the request is simply retried. `4004` MEETING_ENDED has no fix, because a meeting that has ended cannot be joined.